Handed her first Zoom upgrade ticket, a junior mobile developer doesn't know whether to begin by reading release notes, changing code or writing tests. She needs an order of work.

The SDK Upgrade Workflow in the partner-built Zoom plugin, part of the anthropics/knowledge-work-plugins repository, sets out eight steps:

1. Scope the upgrade lane, meaning the exact product and platform.
2. Locate the platform-specific RSS feed.
3. Build the release ledger, the list of releases to pass through.
4. Plan upgrade hops, the jumps from one version to another.
5. Extract required actions per hop.
6. Apply compatibility guards.
7. Validate each hop before continuing.
8. Produce the final upgrade package.

Gathering releases and planning come before guards and validation. The sequence is designed to take a Zoom SDK integration from an older version to the latest with low regression risk.